A media company is sorting its staff into three access tiers on its Claude Enterprise plan. The administrator, Yuki, has finished the two limited tiers by switching features on one at a time. The top tier should simply get everything, and she would like to skip clicking through the whole list.

The Capabilities tab of a custom role has a shortcut for this. Besides enabling capabilities individually, an admin can choose "All capabilities" or "All generally available" to grant everything at once.

Yuki opens Organization settings > Roles, clicks "Add role," names it "Full Access," picks one of those two options on the Capabilities tab, reviews the remaining tabs and clicks "Save." One limit still applies: a feature toggled off at the organization level stays unavailable, because no custom role can grant access to it.